`Request rejected as unprocessable by the model` is an HTTP 400 error shown in Claude Code when the API refuses a request as one the model can't process. The wording comes from the API itself:

```text
API Error: 400 Request rejected as unprocessable by the model (too many or oversized images, or unsupported parameters)
```

Should it recur in a conversation that contains images or documents, remove them yourself. Press Esc twice to step back to before the turns that added them, or run `/clear` to begin a fresh conversation.